# Worked example: a new CA for a two-host Docker Compose MCP tunnel

An operator runs a Claude Enterprise MCP tunnel on two Docker Compose hosts and supplied its server certificate, `tls.crt`. The certificate authority (CA) that signed it is nearing expiry. With preparation complete, the work goes as follows.

**Identify the old CA.** She opens the directory holding the `ca.crt` of the CA that signed the deployed `tls.crt` and runs:

```bash
openssl x509 -in ca.crt -noout -fingerprint -sha256 | cut -d= -f2 | tr -d : | tr A-F a-f
```

The output is the SHA-256 fingerprint in lowercase with the colons removed. She writes it into her records.

**Build the replacement.** In her certificate system she creates a self-signed root CA, used for this tunnel alone and meeting every CA certificate requirement. Its certificate goes into a new directory under the name `ca.crt`.

**Register it and renew.** She and an Owner add the new CA to the tunnel. Only afterward does she renew the server certificate from it on both hosts, checking the result against the new `ca.crt`.

**Confirm each host has switched.** In each deployment directory she runs:

```bash
docker compose logs --since 1h mcp-proxy
```

Host one shows `TLS certificate reloaded` with a time after she copied the new files, so it qualifies. Host two shows no such line, so she creates its containers again. Recreating containers after the copy is the other accepted condition, and a host needs just one of the two.

Both hosts now qualify, so she moves on to the tool-call test. Revoking the old CA waits for that result.